`claude-haiku-5-5` and `claude-sonnet-5` have matching advisor lists as executors, the models that perform the task, in the Claude API's beta advisor tool. Claude Haiku 5.5 suits high-volume, latency-sensitive tasks such as classification, extraction and routing. Both it and Claude Sonnet 5 can consult Mythos and Fable 5.2, 5.1 and 5; Opus 5.6, 5.5, 5, 4.8 and 4.7; Sonnet 5.6, 5.5 and 5; and Haiku 5.5. Opus 4.6 and Sonnet 4.6 are left off, so naming either as advisor returns `400 invalid_request_error`.